A graduate student is writing a survey of how agent protocols handle slow operations, and she needs a proper citation for the document in which the Model Context Protocol (MCP) first laid out a way to start work now and collect the answer later. The document to cite is SEP-1686, titled "Tasks". It is a Standards Track proposal written by Surbhi Bansal and Luca Chang, created on 2025-10-20, and submitted as pull request #1686 in the `modelcontextprotocol/modelcontextprotocol` repository. Its sponsor field reads "None", and its status is Final.

Her survey should describe it as the design as accepted. Because SEP-1686 is preserved as a historical record, changes made to MCP after finalization do not appear in it, and statements about present requirements should cite the current specification and its changelog.